A solar-installation company's assistant reads panel output from a monitoring vendor. The developer narrows the network so that only the vendor's host is reachable and concludes that the vendor key no longer needs attention.

In Claude Managed Agents (beta), the limits on a deployment's parts do not replace each other. Restricting the environment's allowed hosts controls where traffic can go, but it does not stop the agent from using a credential on a host you allowed. On the vendor's host, the key still works with every permission it has.

The developer should keep the host restriction and add the other limits: store the key in a vault, require approvals for risky actions, and reduce the key's permissions at the monitoring vendor, since Managed Agents settings do not limit them.